A rejected HTTP client and a tracing tool that records nothing can have the same cause in the Anthropic Python SDK. The rejection is the `TypeError` raised when `http_client` receives a client from the `httpx` package. The silence comes from tools that patch `httpx`, such as Sentry's `httpx` integration or `respx`, which by default miss the SDK's requests to the Claude API. In both cases the explanation is that the SDK's HTTP layer isn't `httpx`. It is `httpx2`, a fork with a compatible API that ships as a distinct package.